A language-learning company generates lesson packs in batches. Its code treats an out-of-retries idle event as proof that nothing remains open, then reports the pack's background steps as settled. Sometimes steps are still unfinished.

The agent uses Claude Managed Agents (beta, header `managed-agents-2026-04-01`) with async tools, where scripts make the tool calls. After a stop, `retries_exhausted` on the idle event normally comes with no script open. An exception involves an `exhausted` error from outside a model request, that is, a `session.error` event whose `retry_status` has type `exhausted`. If it comes as the thread starts to run again, after the developer answered the last waiting call or after the server resumed its work on a `running` thread, the idle event has `retries_exhausted` while scripts are still open. The server ends them all when the thread next runs, so the code should mark those steps as unfinished.